**I've written plenty of manual Claude API loops. With the SDK tool runner, my attempt to swap the system prompt after a few turns failed. What's different?**

One possible cause is the message thread. Where threads are available, the tool runner (beta, in Anthropic's SDKs) uses a message thread by default. On a thread, three things can't be edited: the system prompt, the tools, and the thread's fixed parameters. An edit to content that the runner has already sent can therefore fail.

Creating the runner without a thread removes this restriction. A separate constraint applies on models with preserved thinking: changing the system prompt, tools, or an earlier message invalidates the thinking blocks that follow, which can produce a 400 error.